A hotel group's operations director pastes one long message into an internal assistant: occupancy is down at two properties, the board deck is due, the budget spreadsheet needs a new forecast, and "figure out where to start." The developer currently splits such messages by hand before sending them on.

Claude Fable 5 suits the message as written. It performs well when given complex, multithreaded requests and asked to determine next steps, which is an improvement over Claude Opus 4.8.

The deliverables are also a strength. In enterprise workflows, Claude Fable 5 improves on Claude Opus 4.8: it follows instructions, stays in scope, and produces professional-grade output on financial analysis, spreadsheets, slides, and documents. The developer can pass the director's whole request to Claude Fable 5 and ask it to decide what comes next.